**Is there some part of Claude Managed Agents, maybe just `/v1/environments`, with better ZDR or HIPAA status than the rest?**

Choosing an endpoint doesn't change the rating. Claude Managed Agents (`/v1/agents`, `/v1/sessions`, `/v1/environments`) is marked not eligible for zero data retention (ZDR) and not eligible for HIPAA readiness, and that applies to all Managed Agents sub-features.

One exception exists, on the ZDR side only: self-hosted Managed Agents is eligible under Legacy ZDR. The exception names Legacy ZDR specifically and doesn't extend to Enterprise Frontier Safeguards (EFS ZDR, in beta). HIPAA readiness has no such exception, so protected health information (PHI) shouldn't go through Managed Agents. Sessions are stateful resources whose transcripts persist until you delete them.